**Step 1 of MCP step-up authorization: parse error information**

"Parse error information" is the first step of the step-up authorization flow, which a Model Context Protocol (MCP) client uses to get an access token with more scopes. Under the 2026-07-28 authorization specification, the client takes the error details from the authorization server response or from the `WWW-Authenticate` header. A header of the second kind looks like this:

```http
WWW-Authenticate: Bearer error="insufficient_scope",
                         scope="files:write",
                         resource_metadata="https://mcp.example.com/.well-known/oauth-protected-resource",
                         error_description="File write permission required for this operation"
```